The login server for a podcast hosting platform forwards its discovery address to a newer hostname, and its token address ends in `?env=prod`. Browsers never minded. Now agents from a self-hosted Claude Managed Agents deployment need to trade workload authorization grants there, which are the JWTs that the deployment signs to get access tokens.

Both habits have to go. An OAuth authorization server that accepts these grants serves RFC 8414 or OpenID Connect metadata with no redirect, and the metadata needs three things:

- the exact `issuer`
- the JWT bearer grant type (RFC 7523) in `grant_types_supported`
- a `token_endpoint` that uses `https` and has no query

The developer serves the metadata directly and drops the query string. One more condition applies if the platform places the token endpoint on a private address: that endpoint must share the host of the issuer URL.